A grant writer's technical assistant needs the finished proposal that an agent saved as `proposal.md`. So far he has asked the agent to paste the whole document into chat again and copied it from there.

When a Claude Managed Agents agent (beta header `managed-agents-2026-04-01`) saves a file with whole-file `write` calls, the full text is already in the session's event log. Each call is an `agent.tool_use` event named `write`, and the last one for that path is the final version. In Python:

```python
doc = ""
for ev in client.beta.sessions.events.list(
    session.id, limit=1000, betas=["managed-agents-2026-04-01"]
):
    if (
        ev.type == "agent.tool_use"
        and ev.name == "write"
        and ev.input.get("file_path", "").endswith("proposal.md")
    ):
        doc = ev.input["content"]  # keep the last write
```

This holds only for whole-file writes, so the system prompt can tell the agent to rewrite the file with `write` when revising. If the agent patches files with `edit`, read the file itself instead of replaying writes.